A freelance developer is building a Go backend for a language tutoring site. For each lesson he needs to open a working run with the assistant, look it up again by ID when the student returns, and change it later.

The beta resource `client.Beta.Bedrock.Sessions` in the Anthropic Go SDK (anthropic-sdk-go) has a method for each job. `New` creates a session through POST /v1/sessions. `Get` reads one through GET /v1/sessions/{session_id}. `Update` modifies one through POST /v1/sessions/{session_id}.

```go
// newParams:    anthropic.BetaBedrockSessionNewParams
// query:        anthropic.BetaBedrockSessionGetParams
// updateParams: anthropic.BetaBedrockSessionUpdateParams
session, err := client.Beta.Bedrock.Sessions.New(ctx, newParams)
session, err = client.Beta.Bedrock.Sessions.Get(ctx, sessionID, query)
session, err = client.Beta.Bedrock.Sessions.Update(ctx, sessionID, updateParams)
```

`New` takes no ID, while `Get` and `Update` take the session ID as a string after the context. All three return `*anthropic.BetaManagedAgentsBedrockSession` and an error, which is why a single `session` variable can hold every result.